Incoming chat messages, transcription and translation can each be received by a web app that embeds Zoom's Meeting SDK Web Client View, using one listener per kind of content. All of them go through `ZoomMtg.inMeetingServiceListener`. The Zoom plugin's Client View skill gives the event name for chat as `onReceiveChatMsg`, for transcription as `onReceiveTranscriptionMsg` and for translation as `onReceiveTranslateMsg`.

```javascript
ZoomMtg.inMeetingServiceListener('onReceiveTranscriptionMsg', (data) => {
  console.log('Transcription:', data);
});

ZoomMtg.inMeetingServiceListener('onReceiveTranslateMsg', (data) => {
  console.log('Translation:', data);
});
```